**Q: My understanding is that I can move a Claude Code session to Claude Desktop even though I sign in with an API key. Have I got that right?**

You have, from Claude Code 2.1.347 on. That release added both the `/desktop` command and the `claude --desktop` flag for people signed in with an API key or a Console account.

Inside a session:

```
/desktop
```

From the shell:

```bash
claude --desktop
```

The `/desktop` command asks before it copies your session to Claude Desktop, so the copy is made only after you have seen and answered that question.